**Claude Fable 5.2 and Claude Mythos 5.2: three computer use versions**

Claude Fable 5.2 and Claude Mythos 5.2 treat three computer use versions in three ways:

- `computer_toolset_20260801` is accepted wherever computer use is offered.
- `computer_20251124` is rejected on every platform except Amazon Bedrock.
- `computer_20250124` is rejected on every platform, Bedrock included.

Code for these two models that must run on more than one platform therefore uses the toolset.